**Q: I thought anything in Managed MCP servers gets pushed to every developer's Claude Code terminal. Why isn't ours showing up?**

Servers in that list aren't added in the terminal. **Managed MCP servers** is on the **Connectors** page of the Enterprise Admin Console, under **Organization settings > Desktop 3P**, and Claude Code in the terminal uses it in a narrower way: each entry's **Tool policy** applies to a plugin's MCP server that has the same name or URL. The entry governs a matching server that a plugin supplies, but it doesn't install one.

A neighboring field on the **Connectors** page, **MCP tool call timeout**, does apply directly. It sets the default time limit for an MCP tool call in Claude Code.